A support engineer at a furniture retailer inherits an AI assistant that a former colleague set up. She has its identifier from a handover note, but nobody remembers what instructions, model or tools it was given.

The assistant is a Managed Agents agent, so the Claude API's Get Agent endpoint fits. This beta endpoint retrieves one agent by its ID and is called as `GET /v1/agents/{agent_id}`. She puts the identifier in the path and sends the Managed Agents beta header:

```bash
curl https://api.anthropic.com/v1/agents/$AGENT_ID \
    -H 'anthropic-version: 2026-10-21' \
    -H 'anthropic-beta: managed-agents-2026-04-01' \
    -H "Authorization: Bearer $ANTHROPIC_API_KEY"
```

The reply is the agent object. In the example response it includes `name`, `description`, `system`, `model`, `tools`, `skills` and `mcp_servers`, which covers what the handover note left out.